# Five mistaken beliefs about organization webhooks and storage buckets

These corrections apply to organization webhooks, a beta feature of the Claude API, and to the events it sends about customer-owned storage buckets, which Anthropic checks daily.

**"Uploads succeed, so the `false` in `status.healthy` is a bug."** The check also fails on a changed setting, and an added lifecycle rule is one example. After a repair, the value usually stays `false` until the next check passes. Don't hold off for `external_storage.recovered`, which might not be delivered.

**"A passing check means that every kind of object is reaching the bucket."** The IAM roles for Transcripts and Safety Cases can fail alone while the daily check still passes. Both storage events might then be missed, and `status.healthy` might not move. Confirm for yourself that those objects appear.

**"If the webhook is silent, the email will cover it."** When buckets at several organizations, including yours, begin failing on the same day, you might get neither the events nor the emails. `status.healthy` is usually `false` in that case. A different gap opens when your default workspace's encryption key fails and that key encrypts the endpoint's name, description, or signing secret: every event might be missed until the key works again, though `status.healthy` remains current.

**"The signing secret can be fetched later."** The `whsec_` value in `signing_secret` is created with the endpoint and returned only when you create the endpoint or replace the secret. Store it securely at that moment.

**"Disabling an endpoint frees a slot."** The limit is 32 endpoints for each organization, and those whose `state` is `disabled` count along with the `enabled` ones. If Anthropic did the disabling, `disabled_reason` gives the cause, and otherwise the field is empty.